**Second-tool comparison**

A second-tool comparison extends a test of Claude or another AI assistant. After probing the first assistant on a topic you know well, run that same topic through a second AI tool, which can be a different model or a different platform. Then compare the two sets of results and ask whether the errors were the same and whether the strengths were the same. It is a stretch goal, done after the main tests.